The `*` domain entry in Claude Tag, which allows every host for requests going through Agent Proxy, never carries a credential. A connector, which gives Claude its own credential for a tool, still sends that credential only to its allowed websites. While `*` is active, requests the entry allows to hosts that no connector covers go through with no credential attached. Requests to a federated connection's hosts can also go through with no credential.